**`overloaded_error` is a type, while 529 is a status**

`overloaded_error` is a value of `error.type` in Claude API errors, but SDK error classes go by HTTP status and error code. A 503 carrying that type counts as a 5xx, not a 529. An error event in a stream matches no status class or error-code class, since its status is the stream's 200 or is missing. To classify by type, read the error's `type`, spelled `Type` in C#, `Type()` in Go, `type()` in Java, `getType()` in PHP and `error_type()` in Rust.